ITU-R BT.601 is the conversion that `convertYUV420ToRGB` applies in the Linux Qt example of the Zoom plugin's SDK wrappers guide (anthropics/knowledge-work-plugins). Red is Y + 1.402·V, green is Y − 0.344·U − 0.714·V, and blue is Y + 1.772·U, where U and V have already had 128 subtracted. `qBound` clamps each channel to 0–255 before the pixel is written.

```cpp
// ITU-R BT.601 conversion
int R = qBound(0, (int)(Y + 1.402 * V), 255);
int G = qBound(0, (int)(Y - 0.344 * U - 0.714 * V), 255);
int B = qBound(0, (int)(Y + 1.772 * U), 255);

image.setPixel(x, y, qRgb(R, G, B));
```